**The `approves` verdict and protected files**

In Claude Approvals, `claude: approves` lets Claude approve a pull request. For a protected file, one that controls how pull requests are reviewed, two conditions hold: a rule has to apply to that file, and every rule that applies has to say `approves`. A rule on `"**"` can count as the one that applies. Three kinds of change are exceptions that no rule overrides: Claude doesn't approve a pull request that changes a `.gitattributes` file, a symlink, or a submodule pointer.